**Q: I plan to parse headings out of parallel LLM results. Same prompt, so same layout, correct?**

Don't count on it with a loose format instruction. In the Claude Cookbook notebook "Basic workflows" (December 19, 2024, Python), the parallelization example sent an identical prompt for four stakeholder groups and asked only for "clear sections and priorities". The recorded layouts differed. The Customers and Suppliers analyses used high and medium priority headings, while the Employees and Investors analyses used "Priority 1", "Priority 2" and "Priority 3". Timeline ranges varied too: Customers had 0-3, 3-12 and 12+ months, Employees had 0-3, 3-6 and 6+, and Investors had 0-6, 6-18 and 18+. This is a single sample output from demonstration code that does not name a model version.